**Two uses of `projects.tags.retrieve`**

`projects.tags.retrieve` takes a claude.ai project's ID and returns the project tags on it now. In the Python SDK it is part of the beta Admin API for Claude Enterprise. Call it after an update to verify the result, or ahead of one to learn the current values. When the project has no tags, `tags` is `{}` and the loop below prints nothing.

```python
client = anthropic.Anthropic()

project_tags = client.beta.organization.apps.projects.tags.retrieve(
    "claude_proj_01KGp4eZNug9ri4kE35RSppq"
)

for key, value in project_tags.tags.items():
    print(f"{key}: {value}")
```